Before every call, the account executives at Gabriel's company juggle browser tabs, reading up on the customer in one and checking the CRM (the customer relationship management system) in another. Gabriel, the developer who supports the sales team, wants to prototype an agent that brings both together, and he is practicing with Anthropic's agent-sdk-workshop repository.

The Freeform breakout, the workshop's build-your-own exercise, suggests a sales ops agent as one of its ideas. It pairs two tool categories, `knowledge` and `support`, for customer research and CRM context.

Freeform pre-selects nothing, so Gabriel edits `config.py` himself. He uncomments one of the two categories, writes a three-sentence system prompt and runs `./workshop breakout freeform` from the repo root. Then he adds the second category and runs again. For mock data, he copies from another breakout or writes his own.